One reported problem is enough to make a game studio's localization script quit. The Ruby code stops reading as soon as the agent's session signals trouble, and the developer wonders whether the translation work had actually ended.

It may not have. In Claude Managed Agents, work can stay open after a `:"session.error"` event, so the loop should record the error and continue streaming. The event that should break the loop is `:"session.status_terminated"`. Using the Ruby SDK's `client.beta` namespace, the two branches look like this:

```ruby
stream = client.beta.sessions.events.stream_events(session.id)

stream.each do |event|
  case event.type
  in :"session.error"
    puts "\n[Error: #{event.error&.message || "unknown"}]"
  in :"session.status_terminated"
    break
  else
    # remaining event types
  end
end
```

The error branch has no `break`. Its expression `event.error&.message || "unknown"` logs the message when one exists and prints "unknown" otherwise.